No fresh model run is required after discovering that an eval's rubric or ground truth was mistaken. The baseline transcripts from the Claude-powered app are already saved, so once the error is fixed, the judge can simply score those same transcripts again. Doing so ahead of the first round of iterative changes gives the loop a corrected starting score. The procedure is known as re-grading the baseline in place.